# Questions about failing well in a `spawn-runner` hook

These answers cover Claude Code self-hosted environments, which are in public beta on Team and Enterprise plans. The `spawn-runner` hook is the script that the orchestrator runs for each spawn request in order to start an on-demand runner.

**My platform rejected a duplicate workload name for a re-opened session. Does the exit code matter?**
It decides how soon the session is blocked. A re-opened session is one whose user sent a message after its runner exited. If the hook finds the workload already there and exits 1, the session moves from **Queued** to **Failed** in the **Activity** tab once 10 such requests have happened in a row. With exit 2 or higher, it is **Failed** right away.

**What error text will an admin see in those cases?**
The tail of the hook's stderr. A hook that wrote nothing there yields only `exit` and the code, such as `exit 1` or `exit 2`. A line like this gives the reader more to work with:

```bash
echo "workload $name already exists" >&2
exit 1
```

**Can debugging detail go to stdout instead, to keep it private?**
Stdout is no more private. The orchestrator's log receives the hook's stdout and its stderr, so secrets must stay out of both streams.

**What happens when the hook exits non-zero on a pre-warming request?**
A pre-warming request boots a standby runner ahead of any specific session, which leaves no session to fail. The orchestrator logs the exit locally only, and the server issues a new request for the spawn after the `--expected-spawn-seconds` lease runs out.